**I figured the `anthropic` crate encrypts its connections with whatever TLS library my operating system has. Is that right?**

Only if you ask for it. TLS is the protocol that secures HTTPS connections, and the Anthropic Rust SDK uses the rustls library for it unless you choose differently. The choice is a Cargo feature, meaning an optional switch on the crate, and it is called `native-tls`:

```bash
cargo add anthropic --features native-tls
```

Turning on `native-tls` puts the system's TLS library in place of rustls. Leave it off and your build stays on rustls. The Rust SDK is in beta, and its reference is at https://docs.rs/anthropic.